Jonas maintains a help desk system and wants to open it to AI assistants. He has three things to offer: knowledge base articles, a reusable outline that staff use when summarizing a ticket, and an action that reassigns a ticket. He had planned to expose all three as callable functions.

The Model Context Protocol (MCP) has a separate server feature for each. An MCP server is a service that supplies context and capabilities to clients, the connectors inside an LLM application.

- **Resources** are context and data for the user or the AI model to use, which suits the articles.
- **Prompts** are templated messages and workflows for users, which suits the summary outline.
- **Tools** are functions for the AI model to execute, which suits reassigning a ticket.

A server can offer any of these features, so Jonas can start with just one.